A fishing-charter marketplace finished its migration last week: the trip-planning agent no longer uses the long-lived secret that a developer once stored for the tide-and-booking tool. To tidy up, the developer plans to archive the old entry.

Archiving is the wrong cleanup here, because in Claude Managed Agents archiving a credential can leave its secret stored. The agent now uses a `wag` credential, through which the self-hosted server gets an OAuth token for each agent with a workload authorization grant (beta). When such a credential replaces an earlier one for an MCP server, two things happen to the old one. Its secret is revoked at the place that issued it, once nothing uses it any longer. Its credential is deleted from the vault.

The developer therefore checks that no other agent still depends on the old secret, revokes it at its issuer, and deletes the entry.